An SSH key that can reach a private repository doesn't, by itself, make that repository usable for a test session in a Claude Code self-hosted environment (public beta, Team and Enterprise plans). Pick a public repository, or one whose HTTPS URL the host already clones with no credential prompt. Cloning over SSH is possible, but it takes a rewrite of git URLs. The reason is that the `https://` URL is what gets cloned by the process executing the session on your host, the self-hosted runner.